**Briefing for Executive Sponsors: Timelines and Evidence for AI Agents**

*Basis: Anthropic's financial services guide to building autonomous AI agents.*

**Why delivery is slower in this industry.** Teams in other industries can deploy and iterate quickly. Financial institutions, the guide notes, must work through regulatory approvals, risk assessments and stakeholder alignment at each stage.

**Why expectations should be set at the start.** Anthropic gives three benefits of realistic timelines stated upfront. They help secure executive buy-in, they help allocate sufficient resources, and they help avoid the perception of failure when a deployment takes longer than anticipated.

**What durations to plan for.** The guide scopes a use case by its risk category:

| Category | Timeline | Examples |
|---|---|---|
| Low-risk internal agent | 4-5 months | Research assistant, back-office automation |
| Medium-risk customer-facing | 6-9 months | Service chatbot, account opening |
| High-risk trading/advisory | 9-12 months | Portfolio management, trade execution |

**What evidence to ask for during the pilot.** Success metrics should be defined clearly and be measurable and achievable. The guide's illustrations are 85% accuracy on defined tasks, time savings of 50%, and positive feedback from users. These are offered as examples of good targets.

**What evidence to ask for at enterprise scale.** Once agents are scaled across the enterprise, the guide advises measuring real impact by tracking operational errors, response times and compliance scores. Showing concrete ROI is how the program secures continued investment.